**Smallest test request to stream from `claude-opus-5-6` in C#**

*First day with the Claude API. I want to stream something tiny, like a haiku, from `claude-opus-5-6` with the C# SDK. How do I say which model to use, and where does my prompt go?*

Both go into a `MessageCreateParams` object. `Model` names the model, `MaxTokens` sets the token limit, and `Messages` holds the conversation, here a single `UserMessageParam` whose `Content` is your prompt:

```csharp
var parameters = new MessageCreateParams
{
    Model = "claude-opus-5-6",
    MaxTokens = 64000,
    Messages = [new UserMessageParam { Content = "Write a haiku" }]
};
```

Pass that object to `client.Messages.CreateStreaming(parameters)`. From there you can read the events with `await foreach`, or call `.Aggregate()` when you only want the final `Message`.